**Q: If I approve a Claude Enterprise increase request by ID, the member gets whatever they asked for, correct?**

Not quite: the request has no requested amount, so you supply the new cap when approving. With the Spend Limits API in the Python SDK:

```python
client = anthropic.Anthropic()

increase_request = client.beta.organization.spend_limits.increase_requests.approve(
    "slir_01AbCdEfGhIjKlMnOpQrSt", amount="75000", suppress_notification=True
)
```

This writes a per-user spend limit for the requester and moves the request to `approved`. The amount is a decimal string in minor units, such as cents. To refuse instead, call `POST /v1/organizations/spend_limit_increase_requests/{id}/deny` with the same ID. Pass `suppress_notification: true` (`True` in Python) on either call when your own system tells the requester the outcome. Both endpoints need the `write:spend_limits` scope, and denying an already-approved request is rejected.